**Questions a law firm asked before billing claude.ai work by client matter**

A firm on Claude Enterprise keeps one claude.ai project per engagement and wants monthly spend grouped by matter number. These were its administrator's questions.

*What would hold the matter number?* A project tag. That is a label the organization attaches to a claude.ai project, made of a tag key and a value. A company that tracks departments might use the key `cost_code` with the value `CC-4410`; the firm would use a key for matters and put each matter number in the value.

*Is a matter number a sensible use?* Yes. Charging project work back to a client-matter number, a cost center or any similar code is one of the cases these reports serve. The others are finding the most expensive projects, pulling figures for a single project or a single code, and loading per-project usage and cost into the organization's own systems.

*Which API produces the numbers?* The Usage and Cost Analytics API, which can split Claude Enterprise usage and cost by project, by project tag, or by the two together. The capability is in beta, and its beta header is `analytics-usage-cost-2026-08-24`.

*How is the key spelled in a request?* Look up the tag's name on the tags page under **Organization settings** in claude.ai, lowercase it, and turn every space into an underscore. **Cost code** becomes `cost_code`, so a tag named **Client matter** becomes `client_matter`.

*Is anything needed before the first report?* The firm must have access to project tags, and the tag has to be set on its projects. An administrator can do the tagging in claude.ai or through the Admin API.